**Q: I asked Claude which of our fund's portfolio companies are ready to sell. What kind of answer should come back once it has gone through our Databricks data?**

With the Databricks connectors, Claude might finish a portfolio exit readiness analysis with a summary of the exit-ready companies. In Claude Academy's private equity example, that summary shows each company's IRR (internal rate of return), MOIC (money on invested capital), and a valuation range based on current market multiples. The figures come from earlier steps: Genie, Databricks's plain-English-to-SQL interface, pulls financials and market comparables, and the firm's own Unity Catalog functions `calculate_normalized_ebitda()` and `compute_portfolio_irr()` do the calculations. Those two functions belong to the example firm, so your results depend on what your organization has defined.